**`MessageListResponse` in the Claude Compliance API's local session messages endpoint**

`MessageListResponse` is an object type defined for the Claude Compliance API endpoint that retrieves local session messages, `GET /v1/compliance/apps/sessions/local/{local_session_id}/messages`. Although its name contains the word "List", the object describes a single turn in a local session transcript. That turn is either a user turn or an assistant turn.